Typing a hostname from memory tripped up a developer on a vineyard's harvest-logging agent. One character in the proxy's configuration was off, and the proxy log now repeats `no route for host` whenever the agent calls a tool.

In an MCP tunnel (research preview on Claude Platform), that message has two possible causes. Either `tunnel_domain` differs from the domain assigned to the tunnel, or `config.yaml` was changed and the proxy was never restarted. The developer should open the tunnel detail page, copy the domain exactly as displayed, and paste it into `tunnel_domain`. Saving the file is only half the job, because an edit without a restart produces the same log line. Restart the proxy afterward:

```bash
docker compose restart mcp-proxy
```